If a sandboxed Claude Code session on Linux or WSL2 runs `git clone`, `git init`, or a scaffolding step, the new files escape the built-in write denies for paths like `.git/hooks`. The deny list there is assembled a single time at launch: dependable for the project root, best effort for nested copies found by a shallow scan (the README explains it under `mandatoryDenySearchDepth`). macOS has no such gap, since denies are evaluated when a write happens and thus reach nested files and newly created repositories. This platform difference applies to the sandbox runtime, `@anthropic-ai/sandbox-runtime`, a beta research preview.